At least semiannually, safety and efficacy data on every arm of the study are assessed by a board of suitably expert members. Those members should have no part in conducting the study and no conflict of interest; failing that, measures should exist to minimize perceived conflicts. This describes the Data and Safety Monitoring Board (DSMB) in the customizable example wording for Safety Oversight, Section 10.1.6 of FDA-Clinical-Protocol-Template.md from the clinical-trial-protocol skill in Anthropic's anthropics/healthcare repository.